One glance at the Claude Console sidebar settles which instructions apply before any AWS KMS key is made for Claude. If the words "Account managed by AWS" appear there, the usual setup for customer-managed encryption keys (CMEK) with AWS KMS is the wrong route for that organization. Its route is called CMEK on Claude Platform on AWS.